A 30% to 50% deposit on material-heavy jobs (lower for pure labor), net 15 or net 30 payment in line with existing invoices, a 30-day validity period that shortens when material prices are moving, and change orders approved in writing before work goes ahead are fallback terms for a proposal. Claude is to use them only when past proposals contain no standard terms, and to flag them for the owner to confirm. The defaults appear in the proposal-builder skill of Anthropic's small-business plugin.